**One request, two organizations: one pays and the other runs it**

Take a Claude API call that your product makes for Acme and that Anthropic charges to Acme's organization. The call is processed in your organization, so your rate limits, usage tier, and service tier apply to it, your model access determines what it can use, and your data retention and encryption keys cover it. This split between payer and host is how Linked billing works. It's a beta feature of Claude Platform OAuth that lets customers fund their usage of your app.